**What you get when you say nothing: defaults in a Claude Managed Agents definition**

Most of an agent definition in Claude Managed Agents (beta) can be left blank. Of the nine configuration fields, just `name` and `model` are mandatory. The remaining seven are optional: `system`, `tools`, `mcp_servers`, `skills`, `multiagent`, `description` and `metadata`. Because so much can be omitted, three defaults deserve attention.

*Effort and speed.* The documented example passes `model="claude-opus-5-6"` as a plain string and sets neither value. The create response expands that string into an object:

```json
"model": {
  "id": "claude-opus-5-6",
  "effort": { "type": "medium" },
  "speed": "standard"
}
```

Code that reads this response should expect `effort` as an object whose `type` key holds the level. These values are the ones documented for `claude-opus-5-6`.

*Tool permissions.* Adding the pre-built toolset, `agent_toolset_20260401`, without a permission policy leaves its default policy in force. The tool entry in the response names it:

```json
{
  "type": "agent_toolset_20260401",
  "default_config": {
    "permission_policy": { "type": "always_allow" }
  }
}
```

`always_allow` applies until the developer configures a policy.

*Delegation.* The `multiagent` field lets an agent pass work to other agents, either as subagents or in dynamic workflows, and optionally consult an advisor model. The documented example omits the field, and the response shows `"multiagent": null`. Once the field uses the `multiagent_20261001` type, dynamic workflows start out enabled, and a developer who does not want them has to disable them.